**Q: What's under the hood of Claude Code for GitLab CI/CD? Is it a separate engine?**

It is built on existing pieces: the Claude Code CLI (the `claude` command-line tool) and the Agent SDK. Those two foundations enable programmatic use of Claude, which means Claude can run from CI/CD jobs and from custom automation workflows.

You can see this in the quick-setup job for GitLab. The job installs the CLI with `curl -fsSL https://claude.ai/install.sh | bash` and then calls `claude -p` with a task prompt from its script. The integration is in beta and is maintained by GitLab.